**Q: For my logs I add up every `estimated_tokens_delta` from the `thinking_tokens` messages to get total thinking tokens. That's the real count, right?**

It isn't. In the TypeScript Agent SDK, `estimated_tokens` and `estimated_tokens_delta` on `thinking_tokens` messages (`SDKThinkingTokensMessage`, Claude Code v2.1.153 or later) are estimates meant for progress display. The final count for the top-level agent loop is on the result message, at `usage.output_tokens_details.thinking_tokens`.

Two conditions apply to that figure. It is available when the model or provider reports a breakdown, so your logging code should handle its absence. It also doesn't include subagent tokens, so it covers only the top-level loop's thinking, even when the session delegated work to subagents.